The deploy checklist for a furniture-assembly help bot ends with "flip traffic as soon as the first file lands in the bucket." One more line is needed. For a Claude Platform workspace with Enterprise Frontier Safeguards (EFS, in beta), real traffic should start 10 minutes after the first new object shows up under `slab/` or `safeguards-data/slab/` in the bucket selected under **Sealed Safety Data storage**. Until then, the team sends only test requests with no sensitive data. Before the bucket selection takes effect, Sealed Safety Data (encrypted prompts, responses, and model reasoning) might go to Anthropic-managed storage, even from a new workspace. The timer doesn't work for a bucket that already receives data from another workspace, since new objects there don't show that this change took effect. That team asks its Anthropic account team before going live.